Should-call rate refers to how often a model calls a tool in situations where it ought to. On recent Claude Opus models, which reach for tools more conservatively, this rate gets a measurable lift when a tool's description contains trigger conditions. A trigger condition is wording that says when to call the tool, such as "Call this when the user asks about current prices or recent events", written into the `description` of a Claude API tool definition.